# How to list every failed run of one Managed Agents deployment

This procedure uses the Claude API's beta List Deployment Runs endpoint, `GET /v1/deployment_runs`, from a shell. A deployment run is the record of a Managed Agents deployment being triggered, and a failed run is one whose `error` field is non-null.

**1. Request the first page.** Narrow the list with `deployment_id` and set `has_error=true`.

```bash
curl -G https://api.anthropic.com/v1/deployment_runs \
    --data-urlencode "deployment_id=$DEPLOYMENT_ID" \
    -d has_error=true \
    -d limit=1000 \
    -H 'anthropic-version: 2026-10-21' \
    -H 'anthropic-beta: managed-agents-2026-04-01' \
    -H "Authorization: Bearer $ANTHROPIC_API_KEY"
```

The endpoint takes three optional headers: `anthropic-version`, `anthropic-beta` and `anthropic-workspace-id`. The call above sends the first two.

**2. Read the response.** The runs arrive in `data` as `BetaManagedAgentsDeploymentRun` objects. A page holds up to 20 runs by default, and `limit` raises that as far as 1000.

**3. Follow the cursor.** If `next_page` is not null, send its value back as the `page` parameter by adding `--data-urlencode "page=$NEXT_PAGE"` to the call. Stop once `next_page` is null. The cursor is opaque, so pass it unchanged. An invalid or expired cursor produces a 400.

**4. Check an empty result.** A `deployment_id` that doesn't exist returns status 200 with empty data, so a typo in the ID looks the same as a deployment with no failures. Verify the ID before reporting that all is well.

To see the successful runs, those with a non-null `session_id`, switch to `has_error=false`. Dropping `has_error` returns both outcomes, and dropping `deployment_id` covers every deployment in the workspace.